**Q: My understanding is that the competitive-analysis skill in anthropics/financial-services lets Claude reword my slide titles or swap a chart for a table if it thinks that reads better. Right?**

No. The skill tells Claude always to use exact titles and section names when you specify them, to build a chart when you say chart and a table when you say table, to include every competitor and data point you list, and to keep exact values when you give them. Titles must also fit without overflow, and no elements may overlap.

Claude has latitude where you stay silent: creative titles, visualization type, number of competitors and rounding are case-by-case calls when you haven't specified them. The number of competitor categories and which dimensions to compare are case-by-case as well.